Documenting a table for a team begins with six facts: what it represents, what one row stands for, which column or columns form its key, roughly how many rows it has as of a stated date, how often it updates (real-time, hourly, daily or weekly), and which team or person is responsible. These appear as Description, Grain, Primary Key, Row Count, Update Frequency and Owner at the top of the Markdown schema documentation template in `/explore-data`, a skill of the data analyst plugin in Anthropic's knowledge-work-plugins GitHub repository.